**The Wolfram Alpha LLM API can return much more than the question needs**

The Wolfram Alpha LLM API went well beyond the question in the Claude Cookbook recipe of April 3, 2024 that connects it to Claude as a tool. Asked "What are the 5 largest countries in the world by population?", it gave the ranked list and then continued with sections on names, flags, locations, geographic properties, demographics, capital cities, economic properties, employment, the UN Human Development Index and Wikipedia page hits history. The recipe's Python code passed the whole response to Claude as the tool result.